An events company gives Claude tools for handling venue bookings, and its developer wants a server to approve each action before it runs. In the settings, the relevant switch reads off and won't move.

Two switches in Inference hooks, a Claude Enterprise feature, control this, and both are on by default. **Check prompts and tool calls** sends each prompt to the organization's AI security server. **Validate tool calls** also sends the tool calls in each of Claude's responses and waits for the allow or deny verdict before they run.

The second depends on the first. A colleague had turned off **Check prompts and tool calls**, which makes **Validate tool calls** show as off and locks it. The developer turns prompt checking back on and confirms that **Enforce verdicts** is on, because tool call validation has no effect otherwise.